A database administrator needs one noisy alert in Datadog to stay quiet during tonight's maintenance, and an old team script seems to do that already. The script calls `POST /api/v1/monitor/{id}/mute` with this body:

```
{"scope":"host:foo","end":<unix_s>}
```

According to the datadog-api skill's reference in Anthropic's claude-tag-plugins repository, that endpoint and its counterpart `POST /api/v1/monitor/{id}/unmute` are legacy. Both have been removed from the API reference, although they still respond. The skill's reference prefers a v2 downtime, which is a scheduled period that suppresses monitor notifications. To mute, he creates one with `POST /api/v2/downtime`, giving the required `scope` and setting `monitor_identifier` to `{"monitor_id": <id>}`. To unmute, he cancels that downtime with `DELETE /api/v2/downtime/{id}`, which returns `204 No Content`.